A ticker, a fund name or a Morningstar ID can each identify the fund when a user asks Claude to rate, analyze or look up a specific one. Such a request calls for an analysis of that fund's Morningstar Medalist Rating, pillar scores included, based on live Morningstar MCP data. The Morningstar plugin for Claude provides this through its medalist-rating-analyzer skill.